**I excluded `docker compose *` from the sandbox in Claude Code, yet when Claude runs another command followed by `&& docker compose`, it still seems to be sandboxed. I thought a match meant it always ran outside?**

A match doesn't guarantee that. The `sandbox.excludedCommands` setting lists patterns for commands that run outside Claude Code's Bash sandbox, but certain forms of a matching command can remain inside it. A command chained after another one with `&&` is one such form, and it fits what you describe. So look at the whole command line Claude ran before concluding that your pattern is wrong. On Linux and WSL2, there is a separate cause to rule out: Claude Code ignores the entire list while `CLAUDE_CODE_SUBPROCESS_ENV_SCRUB` is set to `1`.